**Code review: setting up a test-running session with Claude Managed Agents and the Go SDK**

The pull request creates a Managed Agents session through the beta Go API and handles a custom tool, meaning a tool that the application runs when the agent emits an `agent.custom_tool_use` event. The author described the handler this way: "Whenever the event shows up, I run the tests and send back the output."

**Blocking: the permission is ignored.** Every such event carries `evaluated_permission`, and the handler must inspect it first. An `ask` needs a confirmation ahead of execution. A `deny` gets neither an execution nor a result.

**Blocking: wrong ID in the reply.** The submitted code has this line:

```go
CustomToolUseID: session.ID,
```

The session ID already goes to `client.Beta.Sessions.Events.Send` as its second argument. `CustomToolUseID` identifies the particular call being answered, so it needs the ID of the `agent.custom_tool_use` event, something like `sevt_abc123`.

**Requested: enable async tools.** The ticket calls for them, and the session parameters omit them. Add this field to `anthropic.BetaSessionNewParams`:

```go
AsyncTools: anthropic.BetaManagedAgentsSessionAsyncToolsParamsUnion{
    OfEnabled: &anthropic.BetaManagedAgentsSessionAsyncToolsEnabledParams{},
},
```

**Approved: the fixture upload.** This part is correct as written:

```go
file, err := client.Beta.Files.Upload(ctx, anthropic.BetaFileUploadParams{
    File: csvFile,
})
```

`csvFile` comes from `os.Open("data.csv")` and is closed with `defer csvFile.Close()`. The method receives an open file in `File`, and the author keeps the returned `file.ID` as the handle for the upload, which the session setup then references.